**Q: Claude Code keeps giving me `API Error: 401` on our shared Linux server. My home directory is mounted over the network. Could that be related?**

It could. When a Claude Code request fails with `API Error: 401` and the configuration directory (`~/.claude`, or the directory set in `CLAUDE_CONFIG_DIR`) lives on a network filesystem, check whether that filesystem is full or whether you have used up your quota on it. Claude Code needs free space to write a new or renewed login to its plaintext credentials file, `.credentials.json`. With no room left, the save can't happen. If space turns out to be the cause, free some up on that filesystem and sign in again with `/login` or `claude auth login`.